**Q: A colleague told me that connecting Claude to Close is all or nothing, so if I let it create leads it can also edit and delete records. True?**

No, that is mistaken. Writing data through the Close MCP server, the Model Context Protocol connection between Claude and Close CRM, is optional, and it comes in two levels. During setup you can allow only safe writes, such as creating a lead, or you can allow full writes, such as editing or deleting. If you want Claude to add leads without changing or removing records, choose safe writes only. Editing and deleting are the examples that the Claude marketplace listing gives for full writes.